# Design Note: A Remote MCP Server for Our Claude Plugin

**Context.** Our ticketing product needs Claude to look up tickets and update them. Reading from or acting in a product's data is the condition for including an MCP connector in a Claude plugin, so the plugin gets one. The connector points at a remote MCP server that we build and host ourselves. Our tools act on each user's own account, so the server uses OAuth sign-in.

**Options.** A plugin may reference remote MCP servers, local MCP servers, or several of each.

- *Local server.* It runs in Claude Code, and in a Cowork session running on the user's computer in the desktop app. It doesn't run in chat.
- *Remote server.* It reaches users on every surface. Most plugins choose remote servers for this reason.

**Decision.** We reference one remote server. Many of our customers work in chat, and a local server would leave them out.

**Consequences.**

- *Reach.* Once the server is live, people can use the product in Claude chat on web, desktop, and mobile, as well as in Cowork and Claude Code.
- *Release cadence.* A tool we add to the server later arrives in every plugin that references the server, with no new plugin release. Adding a tool for merging tickets next quarter is therefore server work.
- *Ownership.* Building and hosting the server is our responsibility.
- *Room to grow.* If we later want a local server for Claude Code users, the same plugin can reference it next to the remote one.